**New branch for a specific Claude API error code: top or bottom of the handler?**

Above anything broader. An error code is the narrowest way to identify a failure, an HTTP status is wider, and a catch-all such as Python's `anthropic.APIStatusError` is wider still. If a wide branch comes first, it takes the error and the narrow one never runs. The rule holds for whichever SDK you use. In Python (latest SDK version), the order looks like this:

```python
except anthropic.EnforcedSpendLimitReachedError as e:  # one error code
    print(e.api_message)
except anthropic.RateLimitError as e:  # one HTTP status
    print(e.request_id)
except anthropic.APIStatusError as e:  # every other error response
    print(e.status_code, e.type)
```

Because the Messages API returns `enforced_spend_limit_reached` with a 429, swapping the first two branches would send spend-cap errors to `RateLimitError`.